**So I was poking around the research-agent demo, and before I point `/competitive-analysis` at a company I barely know, I'm wondering: will it give me the basic background first, or does it assume I already have that?**

The background comes first. In the research-agent demo of Anthropic's anthropics/claude-agent-sdk-demos repository, the `/competitive-analysis` slash command opens its analysis framework with a section called Company/Product Overview. That section asks for three groups of information:

- What the company does and its core value proposition
- Its target market and customer segments
- Its size, funding and key milestones

In the prompt, the first point is worded "What do they do? Core value proposition". The overview is the first of five framework sections.